**Client-side digest: three hashes per replayed request**

The client-side digest for preserved thinking consists of hashes that an application computes over its own Claude API requests. It covers the canonical `system`, the `tools` keyed by name, and the `messages` up to each replayed thinking block. Those are the three parts to which a thinking block is bound on models such as Claude Haiku 5.5 and Claude Fable 5.2. Comparing logged digests reveals the request where one changed, with no need for the `anthropic-thinking-prefix-mismatch` header, which Anthropic has not published and which may change or stop without notice.